A reflection probe, meaning a small program launched with `dotnet run` to dump a type's members, is a slow way to confirm names in the Anthropic C# SDK for the Claude API. Its first compile takes long enough to be backgrounded in many environments, which leads to a polling loop. The faster route is to put the names found by `strings | grep` straight into `Program.cs` and compile. Any mistaken member is reported in seconds as `error CS1061: 'X' does not contain a definition for 'Y'`.